Setting an unfinished month beside a complete previous month makes the business appear to have collapsed. There are two ways to avoid misleading the owner: make the comparison like-for-like, or mark clearly that the current period is partial. Catching this mismatch before the numbers are shown is the period boundaries check in report-builder, the skill in Anthropic's Small Business plugin that builds repeatable reports.